Anthropic's Enterprise AI Transformation Guide for Life Sciences gives its Step 2 the title "Launch a pilot." The step opens with the claim that good pilots deliver quick wins while building capability. It then gives organizations three instructions: choose projects carefully, show cross-functional potential, and learn rigorously from every experiment. The rest of the step covers project selection, cross-functional showcases, success metrics and pilot post-mortems.